# How to find a method in the Zoom plugin's Android reference map

The Zoom plugin for Claude, in the partner-built folder of anthropics/knowledge-work-plugins on GitHub, keeps an Android reference map for the Zoom Contact Center Android SDK. The map files the SDK's common methods under five headings. To locate a call, decide which job it does and go to the matching group, shown here in the map's own order.

**1. Initializing the SDK or setting its context.** Both methods are written on `ZoomCCInterface`:

```
ZoomCCInterface.init(...)
ZoomCCInterface.setContext(...)
```

**2. Getting a service.** The map calls this group the service factory, and it holds four methods:

```
getZoomCCChatService()
getZoomCCVideoService()
getZoomCCZVAService()
getZoomCCScheduledCallbackService()
```

**3. Running a service through its lifecycle.** Four more methods belong here:

```
init(item)
login()
logoff()
fetchUI()
```

The name `init` appears twice in the map. `ZoomCCInterface.init(...)` is filed under SDK initialization and context, while `init(item)` is filed under service lifecycle and takes an `item` argument.

**4. Controlling an engagement.** One method is named for chat and one for video:

```
endChat()
endVideo()
```

**5. Releasing a service.** A single method, which takes a `key`, fills this group:

```
releaseZoomCCService(key)
```

Three of the groups contain a method that closes something down, so check the heading before choosing. The map treats `logoff()` as service lifecycle, `endChat()` and `endVideo()` as engagement control, and `releaseZoomCCService(key)` as release.